Claude Opus 4.5, 4.6, 4.7, 4.8, 5, 5.5 and 5.6 keep thinking blocks, the record of the model's reasoning, from all earlier turns by default when those blocks are sent back to the Claude API. The same default holds for Claude Sonnet 4.6, 5, 5.5 and 5.6, for Claude Haiku 5.5, for Claude Fable 5, 5.1 and 5.2, for Claude Mythos 5, 5.1 and 5.2, and for Claude Mythos Preview. On each of these models, a new user turn leaves the earlier blocks in the context.